**Connectors and Skills in Claude for M365**

Claude for M365 is the set of Claude add-ins for Excel, PowerPoint, Word, and Outlook. Two features extend what these add-ins can do, and each supplies something different.

*Connectors* supply external context. A connector links an external tool to the add-in so that Claude has information beyond the file or email that is open. Someone working in a spreadsheet or drafting a reply in Outlook uses a connector when the material Claude needs is held outside that workbook or message.

*Skills* supply reusable task recipes. In the add-ins, a Skill comes into play in one of two ways: Claude applies relevant Skills automatically based on what you are doing, or you invoke a Skill directly.

Neither feature has to be relearned from one app to the next. Connectors and Skills work the same way across Claude for Excel, Claude for PowerPoint, Claude for Word, and Claude for Outlook. When you sign in directly with your Claude account, both are enabled in your Claude settings, and the Skills you have enabled there are available in all four add-ins.

That description depends on the sign-in method. If the add-in connects through a third-party platform such as Amazon Bedrock, Google Cloud Vertex AI, Microsoft Foundry, or an LLM gateway, Skills from your Claude settings are not available, and the connectors are the MCP servers that your admin configures.